**Q: I'm testing a custom build of the Claude CLI on my laptop. Is there a local install location that the Python Agent SDK can pick up?**

There is: `~/.claude/local/claude`. Version 0.1.7 of the Python Claude Agent SDK added support for using a locally installed Claude CLI from that path, with the purpose of enabling development and testing with custom Claude CLI builds like yours.

One later change affects this workflow. Version 0.1.8 began including Claude Code in the SDK package by default, and it offered the `cli_path` field in the options for anyone who wanted to use a separately installed build. On 0.1.8 or later, `cli_path` is the explicit way to select your own build.